**I'm building my first chat app on the Claude API. A turn got refused, another model finished it, and now the user has typed a follow-up. What do I put in the history for that messy turn?**

Include every complete content block, exactly as the API returned it. That rule applies after a fallback in a turn that uses Resumable Messages, which is in beta. It covers the complete blocks from the model that refused, the `fallback` block that signals the handover, and the blocks from the model that took over.

Don't rewrite or drop any of them, even text that the second model started again and that you've hidden on screen. The follow-up request also needs the `resumption-2026-10-08` beta header.